# How to Run a Roadmap Update, Step by Step

The roadmap-update skill in Anthropic's Product Management plugin (repository anthropics/knowledge-work-plugins) directs Claude through four steps.

**Step 1: Understand the current state.** What happens here depends on your tools. If a project tracker is connected, the skill has Claude pull the current roadmap items along with their statuses, assignees and dates. It also has Claude identify what is overdue, at risk or recently completed, and surface anything lacking a clear owner or date. If no project management tool is connected, Claude is to ask you to describe the roadmap, or to paste or upload it. Any format is accepted: a list, table, spreadsheet, screenshot or prose description.

**Step 2: Determine the operation.** Tell Claude which kind of change you want to make.

**Step 3: Generate the roadmap summary.** Expect these parts:

- A status overview counting items in progress, completed this period and at risk.
- The roadmap items, each with a name and one-line description, status indicator, target timeframe or date, owner and key dependencies. Items are grouped by timeframe or quarter, or by theme or goal if you prefer.
- Risks and dependencies, covering blocked or at-risk items, cross-team dependencies and items approaching hard deadlines.
- A summary of changes, when an existing roadmap is being updated.

**Step 4: Follow up.** The skill tells Claude to offer a version formatted for a specific audience (executive summary, engineering detail or customer-facing) and to offer to draft communication about the roadmap changes. An offer to update ticket statuses is added only if a project management tool is connected.